A report that an agent generates in Claude Managed Agents (beta) can be downloaded through the Files API, where it is scoped to its session. In Python, with the beta header that `scope_id` filtering requires:

```python
files = client.beta.files.list(
    scope_id="sesn_abc123",
    betas=["managed-agents-2026-04-01"],
)
content = client.files.download(files.data[0].id)
content.write_to_file("output.txt")
```

If an expected file is missing, list again after a short delay; its presence in the list means that the upload is complete. The sandbox location that the agent writes to for this is `/mnt/session/outputs/`.